**Showing Claude what a good tool call looks like**

When a schema alone leaves a tool's purpose vague, sample inputs can make it specific. In Claude API tool use, this helps with a tool that gets no calls because its schema is too generic, with arguments that arrive in the wrong type, and with values that fall outside an enum's allowed list. For that enum problem, pick samples that contain permitted values. The tool definition field that carries such samples is `input_examples`.